Write-only arguments in the Anthropic Terraform provider are arguments whose values are never stored in Terraform state or shown in plan output. One example is `headers_wo` on `anthropic_beta_telemetry_destination`, the resource for an OpenTelemetry destination. Setting a write-only argument needs Terraform 1.11 or later. Terraform cannot see when a write-only value changes, so sending a new value also requires changing the argument's `_wo_version` companion. For `headers_wo`, that companion is `headers_wo_version`:

```terraform
headers_wo         = { authorization = "..." }
headers_wo_version = 1
```